**Q: Plugin installation settings, Rust SDK. I can't find `create` or `delete`. What are the methods called?**

That accessor names them differently. The beta accessor `client.beta().organization().plugins().installation_settings()` in the Anthropic Rust SDK has three methods: `update`, `remove` and `list`.

`update(InstallationSettingUpdateParams)` sends `POST /v1/organizations/plugins/{plugin_id}/installation_settings/{target}` and returns a `BetaPluginInstallationSetting`. `remove(InstallationSettingRemoveParams)` sends `DELETE` to that same path and returns a `BetaDeletedPluginInstallationSetting`. Both address one setting through the `plugin_id` and `target` path segments.

To see a plugin's settings, call `list(InstallationSettingListParams)`. It sends `GET /v1/organizations/plugins/{plugin_id}/installation_settings`, with no `target`, and returns `Page<BetaPluginInstallationSetting>`.

```rust
// params: InstallationSettingRemoveParams
client.beta().organization().plugins().installation_settings().remove(params).await
```